**Q: URL and headers for opening the Zoom RTMS socket from Node?**

In the quick-overview code of the Zoom plugin for Claude (anthropics/knowledge-work-plugins), the client uses the Node `ws` package to connect to `wss://rtms.zoom.us/ws`. RTMS is Zoom's channel for real-time meeting media. The connection sends two headers: `Authorization` with a Bearer access token, and `X-Zoom-Session-ID` with the session ID, which is the `rtmsSessionID` from the `meeting.rtms_started` webhook.

```javascript
const WebSocket = require('ws');

const token = await getAccessToken();

const ws = new WebSocket('wss://rtms.zoom.us/ws', {
  headers: {
    'Authorization': `Bearer ${token}`,
    'X-Zoom-Session-ID': sessionID
  }
});
```

This code is labelled a quick overview. For the comprehensive implementation, the plugin's guide points to `rtms/examples/rtms-bot.md`.